A firm quote needs a drawing. When a customer supplies only written specs, the most the line can get is a ROM, presented to the customer as budgetary and without any account of how the estimate was made; each dimension in the internal model carries the label `from_text`. Asking to send it as firm is declined, and a drawing, once supplied, re-runs step 7, the design step. The rfq-to-quote skill in the Claude for Manufacturing plugin calls this text-only route path A.